**Getting the agent's container into ECR**

To place the agent's container image in an ECR repository in a new AWS account, a deployer first pipes an ECR password into Docker with `aws ecr get-login-password --region <REGION> | docker login ...`. The image is then built with `docker build --platform linux/arm64 -t <ECR_URI>:latest .` and uploaded with `docker push <ECR_URI>:latest`. Here `<REGION>` and `<ECR_URI>` are placeholders for the target region and the repository URI. This three-command sequence comes from the new-fork deployment checklist in LEARNINGS.md of the Long-Horizon Coding Agent demo, Anthropic's archived AWS re:Invent 2025 project at anthropics/riv2025-long-horizon-coding-agent-demo.